Priya runs a support bot written in Go. One night Claude kept calling her order-lookup tool over and over, and she woke up to a long trail of API requests. Her first fix was a hand-written counter around the loop.

The tool runner in the Anthropic Go SDK, which drives the loop between Claude and a program's tools, has a built-in cap. `MaxIterations` in `anthropic.BetaToolRunnerParams` limits the number of API calls and exists to prevent runaway loops:

```go
runner := client.Beta.Messages.NewToolRunner(tools, anthropic.BetaToolRunnerParams{
	// ...
	MaxIterations: 10,
})
```

With this setting the runner stops after 10 API calls. Priya's runner had no cap because the field defaults to 0, which means no limit. In that case only the model's stop reason ends the loop.